**Q: In one Slack channel, Claude Tag replies "Claude can't check this channel for guests because it's missing the required Slack permission (users:read)." Why is it looking for guests at all?**

It checks because of a setting. When **How should Claude work in channels with guests** is set to **Restrict** or **Channel only** for that channel's scope, Claude checks the channel for guests before replying. That check needs Slack's `users:read` permission, and your installation of the Claude Slack app predates it, so the check can't run. The message goes on to say that a workspace admin needs to reinstall Claude to grant the permission. The admin does this by re-approving the app from Claude for Slack (https://claude.com/claude-for-slack), without uninstalling it first.